Suppose a developer has a CSV of streaming-service users and wants Claude to find what drives churn, meaning canceled subscriptions. The file is uploaded first, and its file ID goes into a container upload block in the message that requests the analysis. Claude writes code, runs it on the file, and may produce a downloadable plot. This sequence is the typical way of pairing the Anthropic API's Files API with its code execution tool.